Kenji, who maintains an open-source library, wrote a code-exploration helper for Claude Code and assumed it could only look at files. During one run Claude tried to edit a file, and he wondered whether his settings had been ignored. His helper is an Agent Skill, with this line in the YAML frontmatter of its SKILL.md:

```yaml
allowed-tools: Read, Grep, Glob, Bash
```

Nothing was ignored. The `allowed-tools` field pre-approves the four listed tools while the skill is active, and it does not limit Claude to them. If the skill's instructions lead Claude to edit or write a file, that call goes through Kenji's normal permission settings like any other tool call. Were he to omit the field entirely, nothing would be pre-approved and Claude would use its normal permission model for every tool. Removing tools takes a separate Claude Code field, `disallowed-tools`.